A junior developer finds himself locked out of Claude right after his company's seats change, while the teammates beside him work normally. Months earlier, an admin had set his personal spending allowance to zero, and it never got in his way.

The allowance now measures something different. Per-user spend limits carry over in the Claude Enterprise seat migration. On Standard and Premium seats, such a limit counts only usage credits, called "extra usage" in settings. On usage-based seats, it counts all of the user's usage.

A user with a $0 limit is therefore blocked right after migration, and a user with a very low limit, such as $1, can be blocked soon after. His admin can find the limit in Organization settings → Usage, under Spend limits by user, and raise it to cover his full usage.